**How do I audit changes to the Google-managed data controls on our Google Cloud projects through Anthropic's compliance feed?**

Filter the Claude Compliance API endpoint `GET /v1/compliance/activities` on `platform_google_managed_project_data_controls_updated`. Each match is a `PlatformGoogleManagedProjectDataControlsUpdated` object, recorded when a Google Cloud project's Google-managed data controls were updated. The affected project appears in `gcp_project_number`, a required string containing the project's number. The changes applied in that update are listed in `updates`, an array of objects. Since `updates` is optional, handle entries that omit it.

```
GET /v1/compliance/activities?activity_types[]=platform_google_managed_project_data_controls_updated
```